An investor-research product reads charts and diagrams out of annual reports. Over time its prompt collected tricks to help an older Claude model: transcribe every axis label first, describe each bar, and only then answer. The developer is moving to Claude Opus 5 and assumes the tricks must come along.

They should be re-validated first. Claude Opus 5 is strong at understanding charts, documents, and diagrams, and also at UI and frontend visual replication, meaning reproducing an interface from how it looks. Prompt-side vision workarounds tuned for prior models might therefore no longer be needed. The developer can test this by running the same report pages through Claude Opus 5 with and without the transcription steps, and dropping any step that no longer improves the answers.